**Three ways to test an AI answer**

If an AI tool is working from documents you supplied, request direct quotations in place of paraphrase. For other ways to test an answer, pose the question in several different forms and see whether the responses agree, or have the AI give its sources and check each one yourself. These checks come from Anthropic's AI Fluency guidance on trusting AI output. Whichever ones you perform can be reported in an AI diligence statement, the note that discloses AI's role and your review process.